**Is Legacy ZDR just another storage option inside Enterprise Frontier Safeguards?** *I figured I could toggle between the cards whenever. We use Claude Models on Google Cloud (Anthropic managed).*

It isn't part of Enterprise Frontier Safeguards (EFS, in beta). Selecting the **Legacy ZDR** card (Zero Data Retention) on a workspace's **Data retention** page in the Claude Console takes that workspace off EFS. The card is available only where the page lists it.

On your platform, the way back goes through a different workspace. To use EFS again after **Legacy ZDR** on Claude Models on Google Cloud (Anthropic managed), you create a new workspace on the **Enterprise Frontier Safeguards** card. Factor that new workspace into your plans before saving the change.